**Environment changes that Claude Tag refuses because of a restricted pool**

Clearing `environment_id` on a Slack channel that runs on a restricted pool fails with `400` in the beta Claude Tag API for Claude Enterprise organizations. So does pointing it at another environment, or moving any channel or workspace onto a restricted pool, which is a self-hosted runner pool limited to some members. The code depends on the request. One that also set the channel up gets `slack_channel_set_up_settings_refused`, and any other gets `runner_pool_restricted`.